**Architecture decision record: where the spending stop lives**

**Context.** Our research agent will run unattended with several threads working in parallel. We want the platform, and not the model's own judgment, to halt new spending at a known dollar figure.

**Options considered.**

- *Task budgets on the Messages API.* These are counted in tokens and are advisory: the model uses them to regulate itself inside one agentic loop. They do not give us a platform-enforced dollar ceiling.
- *Session budgets on the Messages API.* This option does not exist, as the Messages API has no session budgets.
- *Session budgets in Claude Managed Agents.* A session budget is a hard cap on one session, denominated in US dollars, written in cents and enforced by the platform.

**Decision.** We run the agent as a Managed Agents multiagent session and set a session budget when we create it.

**Consequences.**

1. *Beta status.* The feature is in beta on all Managed Agents models, and requests need the beta header `managed-agents-2026-04-01`. It is offered on the Claude API, Claude Platform on AWS, and Claude Models on Google Cloud (Anthropic managed).
2. *One pool of money.* We cannot give an individual thread its own allowance. All threads draw on the single session budget, and each thread's consumption is priced at the model serving it, so our estimate has to be built per model.
3. *Data handling.* The feature is not HIPAA eligible, which is true of every Managed Agents sub-feature. It is also not eligible for zero data retention (ZDR), with one exception: self-hosted Managed Agents under Legacy ZDR. Sessions hold state, and their transcripts stay until we delete them. These terms cover `/v1/agents`, `/v1/sessions` and `/v1/environments`.